Nine sample criteria give protocol writers a starting inclusion list to customize. The list opens with signed and dated informed consent and with stated willingness to comply with procedures and stay available for the whole study; it closes with adherence to Lifestyle Considerations (section 5.3). In between is the ability to take oral medication and stick to the regimen, plus angle-bracket placeholders for trial-specific age range, condition and laboratory ranges. It is example text from Section 5.1 of the NIH/FDA protocol template in the clinical-trial-protocol skill in anthropics/healthcare.